# Prompts as versioned server-side resources in Claude Managed Agents

An application that keeps its LLM prompt in the codebase has to treat every wording change as a software release, with a pull request, a CI run and a deployment. Undoing the change costs the same three steps. Claude Managed Agents stores an agent's system prompt on the server instead, so a running service picks up a new prompt, or returns to an old one, without a rebuild.

The unit that makes this work is the agent version. An agent has one `id` for its whole life and a version number that moves. In the Anthropic Python SDK, where these calls live under `client.beta`, creating an agent yields `version: 1` even though the caller never asks for a version:

```python
agent = client.beta.agents.create(
    name="ticket-triage",
    model="claude-sonnet-5-5",
    system=V1_SYSTEM,
)
AGENT_ID = agent.id   # agent.version is 1
```

An update adds a version and leaves the earlier one intact. The call takes the agent ID, the agent's current version and the new system prompt, and the agent that it returns carries the new number:

```python
agent = client.beta.agents.update(AGENT_ID, version=agent.version, system=V2_SYSTEM)
# agent.version is now 2, and the id is the same
```

Each version is immutable, which is why version 1 still holds `V1_SYSTEM` after version 2 exists. A session, meaning one run of the agent, can name the version that it wants when it is created. If version 2 performs worse, the rollback consists of callers passing `"version": 1` with the same agent ID to `client.beta.sessions.create`. Nothing is deployed, and version 2 remains on the server for further iteration.